A custom Agent Skill usually exists on disk as a directory: `SKILL.md` plus supporting scripts or resources. Getting that directory into a Claude Platform workspace in one piece depends on the tool you work in, and three tools offer a helper for it. From the command line, the CLI command is `ant apply`. Rust code uses the SDK's `Upload::from_dir()`. In Python, the SDK function is `files_from_dir()`.